# Decision Guide: Classic, Granular or Both for a Zoom App

Zoom OAuth uses scopes to restrict what an app may do through the API. Both scope types are active: Classic, such as `meeting:write:admin`, and the newer Granular, such as `meeting:write:meeting:admin`. The guidance below comes from the OAuth skill of the partner-built Zoom plugin in Anthropic's knowledge-work-plugins repository.

**Does the app need broad access?** Full meeting management is the skill's example, and it points to Classic scopes. `meeting:write:admin` grants every meeting write permission account-wide, covering create, update, delete, settings and so on.

**Is simpler scope management preferred, or is a legacy app being migrated?** Either situation also favors Classic scopes.

**Does the app need only specific permissions?** Granular scopes fit this case. An app that only deletes meetings can request `meeting:delete:meeting:admin`. One that only updates settings can request `meeting:write:settings:admin`, and one that only creates or updates meetings can request `meeting:write:meeting:admin`. Granular scopes exist because the Classic ones are broad.

**Is the app security-sensitive, or built on least privilege?** The skill recommends Granular scopes for both. Under the principle of least privilege, an app asks only for the granular scopes it needs.

**Do different parts of the app give different answers?** The choice is not exclusive, since one app can request both types. This request combines the Classic scopes `meeting:read` and `user:write:admin` with the Granular scope `meeting:write:invite_links:admin`:

```
scope=meeting:read user:write:admin meeting:write:invite_links:admin
```